**Before I invite a client to a Claude chat: it has an uploaded PDF, an artifact and some connector lookups. What exactly will they see?**

Sharing creates a snapshot of the chat at that moment. Your client will see every message up to that point, artifacts included, along with your name as the person who shared it.

Two things stay hidden. Files you attached, such as the PDF, aren't shown unless the sharing was done within your organization. Raw data from connectors or MCP tool calls is also left out, so the recipient sees only Claude's final responses. Those responses are visible in full, including anything Claude wrote in them about the PDF or the lookups.